**Your own retry after a Claude refusal**

Retrying a refused request on another model is a pattern that developers can implement in their own code against the Claude API. It has three steps. The code detects that the requested model refused, sends the request to a second model, and keeps the conversation on that second model for later turns. A retry sent with no fallback credit token can go to any model, while a retry that redeems fallback credit needs a permitted fallback model of the model first requested.